Jonas has been debugging in one Claude Code session all morning. In a second terminal he just attached his team's issue tracker to his Claude account and finished signing in, yet the open session has none of the new tools. He doesn't want to quit and start over.

The tracker is a connector, an MCP server on his claude.ai account, added here with `claude mcp add --web` (claude.ai login required; v2.1.330 or later on Pro, Max, or Ultra, v2.1.332 or later on Team or Enterprise). Its tools still have to be loaded. In the open session he runs this command, which reloads connectors as well as plugins:

```text
/reload-plugins
```

Starting a new session is the alternative. Either way, he then runs `/mcp` and confirms that the connector is in the list.